Two settings govern the hop from your site to Claude's sign-in after a logged-in user submits the form that adds Sign in with Claude (beta). One is the Content Security Policy: where a `form-action` directive exists, it needs `https://auth.claude.com` added. The other is the redirect's status code. Because 307 forwards what the form contained, the codes to use are 302 or 303.